Scanned or image-heavy PDFs can be passed to host or model vision as PNG images, rendered either as full pages or as bounded regions. Born-digital pages have another option where the page range is supported: conversion to deterministic Markdown, with any coverage gaps made explicit. Both outputs come from PDF Tools, a Claude marketplace plugin, whose tool for the Markdown conversion is `convert_pdf_to_markdown`.